Thinking blocks pass between Claude Opus 5.5 and Claude Fable 5.2 in one direction. Claude Fable 5.2 reads Claude Opus 5.5's blocks, so a move from `claude-opus-5-5` onto `claude-fable-5-2` keeps earlier reasoning. Claude Opus 5.5 can't read Claude Fable 5.2's. On that switch the conversation keeps its text and tool calls, the API drops the thinking blocks without billing them, and the request succeeds. The first turn afterward has higher cost and latency.